Claude Ultra is a consumer plan, as are Claude Max, Pro, and Free, and legacy zero data retention (Legacy ZDR) covers none of the four. The exclusion holds across the ways these customers reach Claude: the web app, the desktop app, the mobile apps, and Claude Code. Legacy ZDR does apply to Claude Code in a different setup, when it uses API keys from an organization under Anthropic's Commercial Terms of Service.